Code Review, which Anthropic made generally available to Claude Team and Enterprise organizations, is set up by an admin. Anthropic lists three steps for getting started. The admin enables Code Review in Claude Code settings, installs the GitHub App, and selects repositories. All three steps are described as the admin's to carry out.